A project coordinator at a construction company, Luis, asks Claude to find last year's site reports. Claude locates and summarizes them. He then asks it to rename the reports and move them into a new folder, and it can't.

Both results fit how the Microsoft 365 connector treats a work or school account. Reading is included: Claude can search and analyze documents across SharePoint sites and OneDrive libraries. Changing files depends on write actions, the capability that lets Claude modify things, which the organization's administrators control. Only when write actions are on for the organization can Claude create, update, copy, move, rename, and delete files in OneDrive and SharePoint. Luis should ask his administrators about turning them on. Until then Claude can still read and search, and in either case it reaches only files that his own account can reach.